**Q: I tried adding an MCP server in Claude Code and got `Can't add to .mcp.json: it lists servers at the top level`. My JSON is valid. What's wrong with it?**

Valid JSON isn't enough here, because the problem is the file's shape. Your `.mcp.json` has its server entries sitting directly at the root of the object. Claude Code expects the project-scope format, where the MCP (Model Context Protocol) servers are nested under a key named `mcpServers`.

Move the server entries down one level. If your file has an entry called `my-server` at the root, change the structure to this, keeping that entry's own settings inside its braces:

```json
{
  "mcpServers": {
    "my-server": {}
  }
}
```

The empty braces above stand in for your existing configuration.